`/legal-clinic:semester-handoff` is the command in the legal-clinic plugin, part of Anthropic's claude-for-legal GitHub repository, that produces end-of-semester case handoff memos. The professor runs it, or departing students run it on their own cases, about 1–2 weeks before the semester ends. Its output is a set of per-case memos together with a summary.

```
/legal-clinic:semester-handoff
```